A payment processor's payout cannot be located as a ledger line in Zoho Books, because the connector provides no list of bank transactions. Anthropic's Small Business plugin works around this with files. The owner uploads a bank statement, requested together with the Profit and Loss export, and Claude checks the processor's settlement report against it. This is the CSV match in `paypal-settlements.md`, and the month-end-prep skill runs it directly at Step 3 whenever the ledger is Zoho Books.